**Getting a Claude Managed Agents agent ID from its name in a shell script**

*I'm scripting setup for my self-hosted server and I only know that the agent is called "Quickstart agent". Can the `ant` CLI hand me the bare ID?*

Yes. List the agents and let `--transform` select the matching entry:

```bash
AGENT_ID=$(ant beta:agents list --format raw \
  --transform 'data.#(name=="Quickstart agent").id' --raw-output)
```

The expression looks in `data` for the agent whose `name` equals `Quickstart agent` and takes its `id`, which the shell stores in `AGENT_ID`. For a different agent, swap the quoted name. You can then supply the variable as `--agent "$AGENT_ID"` to `ant beta:sessions create`. On a self-hosted server, set `ANTHROPIC_BASE_URL` and `ANTHROPIC_API_KEY` (the server API key) beforehand.